The Claude Fable 5 one-time free credits promotion accompanied the July 2026 change that moved Fable 5 to usage credits, which pay for usage beyond what a plan includes. Eligible Pro subscribers and eligible standard seats on Team plans qualified for the credit. Standard seats on seat-based Enterprise plans do not qualify. The credit was tied to the Fable 5 change alone, and neither Fable 5.2 nor Fable 5.1 has an equivalent one-time credit.